Twice is the threshold for refactoring in a Python MCP server: when similar logic gets written a second time, it should be pulled out into a function, and copy-pasting similar code between tools is never allowed. Authentication/authorization logic belongs in one central place, while pagination, filtering, field selection and formatting are common operations that tools should share. These instructions make up the "Avoid Duplication" rule in the Python guide of Anthropic's mcp-builder skill.